**Q: When one work order has two conflicting quantities, couldn't the Claude for Manufacturing plugin save me time by adding them up or keeping the bigger one?**

The plugin's data-consolidate skill rules out both. For a duplicate key (Class 8, a key that repeats where it should be unique), its `mismatch-classes.md` reference gives the proposed fix as "None automatic, ever. Never silently pick one." The skill tells Claude to surface both rows with their full values and to let the user say which one is real. The reference calls summing the rows and picking the larger both wrong, and it warns that both are invisible once done.